# Decision guide: editing imports or calling `httpx2.alias_httpx()`

Version 1 of the Anthropic Python SDK uses `httpx2`, an API-compatible fork of `httpx`. Any HTTP client, transport, timeout or limits object that you construct and pass to the SDK client has to come from `httpx2`. There are two ways to get there.

## Option A: alias the import

Change the import in each file that builds such objects. The rest of the code stays as written:

```python
import httpx2 as httpx
from anthropic import Anthropic, DefaultHttpxClient

client = Anthropic(
    timeout=httpx.Timeout(60.0, connect=5.0),
    http_client=DefaultHttpxClient(
        proxy="http://my.proxy.example",
        transport=httpx.HTTPTransport(local_address="0.0.0.0"),
    ),
)
```

You can also write `import httpx2` and rename the references.

## Option B: alias the package for the whole process

One call to `httpx2.alias_httpx()` at start-up makes `import httpx` resolve to `httpx2`, and `import httpcore` resolve to `httpcore2`, everywhere in the process:

```python
# the very first lines of your entry point
import httpx2

httpx2.alias_httpx()

import httpx  # this is now the httpx2 module

assert httpx.Client is httpx2.Client
```

The call must run before anything imports `httpx`. If it runs later, it raises a `RuntimeError`.

## Which one fits

| Situation | Choice |
|---|---|
| You want the simplest edit to the files that build these objects | Option A |
| You would rather not edit imports in an application | Option B |
| Other code in the application still imports `httpx` and must share clients, transports or exception types with the SDK | Option B |
| You maintain a library | Option A |

The last row follows from a firm rule. `alias_httpx()` is meant for applications, and a library should never call it on behalf of its users.